Whether you need to keep manual edits decides how to repair a Claude Code config that `claude import` can't parse. To preserve your changes, open `~/.claude.json` in an editor and fix the broken JSON syntax yourself. When the edits don't matter, launch plain `claude` with no arguments: it notices the invalid file and offers a reset. Either way, finish by running `claude import` a second time. Both routes resolve the error that reads "Could not read Claude Code config".